# Design note: Entra tenant type and MCP sign-in in Claude Desktop on 3P

The kind of Microsoft Entra tenant an organization has determines which OAuth settings it writes for a remote (`http` or `sse`) MCP server in `managedMcpServers`. Everything here concerns Bring your own client mode, `oauth.mode` `byo`.

## Identifying the tenant

A single-tenant Entra app must set `oauth.tenantId`. Multi-tenant apps leave it blank, as do providers other than Microsoft. GCC High and DoD tenants also leave it unset, and they point `oauth.authorizationServer` at their tenant instead. That setting is a JSON array of the issuer URLs that the sign-in may use. Presets pre-fill it, and the identity provider's admin can supply the value when it is unclear. A GCC High or DoD `oauth` object looks like this:

```json
{
  "mode": "byo",
  "clientId": "<client-id>",
  "authorizationServer": ["https://login.microsoftonline.us/<tenant-id>/v2.0"]
}
```

## Choosing the flow

`oauth.authFlow` selects how Entra sign-in runs for one server. The default, `browser`, opens the system browser. The alternative, `broker`, uses the OS identity broker, which can satisfy Conditional Access policies that require token protection or a compliant or managed device.

The broker is limited to commercial and GCC tenants. For any other tenant, `tenantId` is not set, so the GCC High or DoD object above stays on the browser flow.

## What the broker depends on

| Place | Requirement |
| - | - |
| The entry | `tenantId`, `clientId` and `scope` |
| The device | Registered in Entra, with Company Portal on macOS |
| The app registration | Lists the broker redirect URIs |

In a fleet that includes Linux machines, those machines sign in differently. The broker is unavailable there, and the app uses the system browser wherever that is the case.